**How data location and encryption keys affect removed-repository details in Claude Tag**

Storing data outside the US has an effect on Activity Feed events when a Bundle change is made through the Claude Tag API (beta, Claude Enterprise only): repositories removed from the Bundle are identified by GitHub ID alone. Both conditions are needed for that case. A customer-managed encryption key has the same effect by itself, whether the organization uses one, might use one, or couldn't be checked for one. A report built on these events should then take IDs rather than names from the `github_access_changes` items in `ccr_agent_proxy_profile_updated`.